A `.catch` handler attached to a Claude Code policy mod's `plugin.register` hook makes the check fail closed when it throws. The `plugin.register` event arrives when another mod is about to load, and by default a throwing hook is skipped and that mod loads. Move the check into a named function such as `checkMod`, then chain the handler:

```javascript
on('plugin.register', checkMod).catch(async ($, e, next) => {
  if (e.tier !== 'user') return next(e)
  if (e.provides && !next.called) return next({ ...e, provides: { ...e.provides, modules: [] } })
  return { refuse: 'Acme policy check failed, so this mod was not loaded' }
})
```

With it in place, a user's mod doesn't load when `checkMod` throws. Don't rely on the handler when the check exceeds its time limit. The `e.provides` field requires v2.1.326 or later.